The Adobe Workfront plugin for Claude includes six lookup tools covering users, teams, projects and region:

- `approvals_get_current_user`
- `approvals_find_user_by_name`
- `approvals_find_team_by_name`
- `approvals_find_project_by_name`
- `approvals_get_projects_by_owner`
- `approvals_get_adobe_region`

Two of the names concern users, one concerns teams, two concern projects and one concerns the Adobe region. All six use the `approvals_` prefix.